Before a Claude Enterprise organization can start pulling chat data, file content, and activity feed events programmatically, its Primary Owner has to visit Organization settings > API and switch on the Compliance API. Owners and Admins of that organization cannot do it. When the organization is linked to a parent, the step moves to the parent's Primary Owner, or, under Centralized Management, to a parent Owner working at admin.claude.com > API keys.